**File ID (Files API)**

A file ID is the short identifier that Anthropic returns after storing a file uploaded through the Files API, the file storage part of the Claude API. An example value is `file_011CNha8iCJcU1wXNR6q4V8w`. The app includes this ID in every later request about the file, in place of the file's content. For that reason the app should keep the file ID on its server. An app that answers questions about an employee handbook, for instance, saves the handbook's ID once and sends it with each question.